**Image thumbnails in Ghostty and kitty**

Users of the Ghostty and kitty terminals began seeing small image previews in Claude Code's fullscreen transcript on December 18, 2026, with version 2.1.353. Sessions on third-party providers were excluded. To view an image at a larger size, click its thumbnail. To do without thumbnails altogether, set one environment variable to zero, `CLAUDE_CODE_IMAGE_THUMBNAILS`:

```bash
CLAUDE_CODE_IMAGE_THUMBNAILS=0 claude
```